Answers from a pharmacy-school study aid on Claude Opus 5.6 wander on multistep dilution problems. Its developer would like to improve them by editing the prompt alone.

Three prompting techniques help Claude work through a problem. First, general instructions such as "think thoroughly" often beat a prescribed sequence of steps. Second, multishot worked examples, meaning several sample cases placed in the prompt, shape how Claude approaches similar problems in its thinking blocks. Each example gives a problem, the method to apply, and the expected answer, so three solved dilutions would suit this app. Third, a request to self-check, such as "Before you finish, verify your answer against [test criteria]," catches errors reliably, especially in coding and math.

If the app ever runs on Claude Opus 5, the self-check request should come out. That model verifies its work well unprompted, and the instruction can cause over-verification.